A small team runs a recipe-planning app on the Claude API, and its founder sees that generated text is a growing part of the bill. Some replies ramble, a few run on far too long, and garbled user input produces paragraphs of apology. She wants to know which controls exist before she considers a weaker model.

The Claude Cookbook guide "Cost Optimization on the Claude API", published August 9, 2026, names three levers for output tokens, one for each of her symptoms. For runaway replies, she caps generation with `max_tokens`, a hard ceiling on tokens in one response. For everyday rambling, she specifies the exact output shape in the prompt. For unusable input, she registers a stop-sequence sentinel: a marker string that Claude is told to emit when it can't proceed, and that halts generation as soon as it appears.